Real estate agent Dmitri pressed the connect button for his calendar service in the Claude desktop app, and his web browser jumped to the front with a login page. Last week a different service connected instantly with no login at all, so he wonders which behavior is correct.

Both are normal for Claude connectors, which link Claude to outside services. When a connector uses sign-in, Claude takes the user to the service's sign-in page. From the desktop app that page opens in the user's browser, and on claude.ai it opens in the same browser tab. Dmitri signs in, reviews the access Claude asks for, and approves it. A connector that doesn't use sign-in connects as soon as the button is selected, with no page to visit, which explains last week's instant result.